`permissions.blockWritesOutsideWorkingDirectories` (Claude Code v2.1.314 or later) refuses file-tool writes in three less obvious places. One is a directory that `additionalDirectories` lists only in repository settings, meaning `.claude/settings.json`, or `.claude/settings.local.json` unless git reports that file as untracked. Another is the worktree of an `isolation: worktree` subagent when it sits outside the working directories. The third is a directory named by `autoMemoryDirectory` in repository settings. Adding a working directory lets each of these writes through. Since `/add-dir` requires an existing directory, give it the `.claude/worktrees` directory at the repository root for subagent worktrees.